# Incident review: a timezone update that arrived during a pause

**Summary.** A service built on Claude Managed Agents (beta) with the Python SDK failed to pass a user's timezone to a session. The agent's primary model supported mid-conversation system messages, and the session had no async tools.

**What the service sent.** When a profile lookup finished, a background job made this call:

```python
client.beta.sessions.events.send(
    session.id,
    events=[
        {
            "type": "system.message",
            "content": [
                {
                    "type": "text",
                    "text": "The user's current timezone is America/New_York.",
                },
            ],
        },
    ],
)
```

The request was well formed. A `system.message` gives the agent privileged system-level context for the accompanying turn and all later turns, which is what the job intended.

**Why it was rejected.** At that moment the session was idle with a `requires_action` stop reason, meaning that a tool call was waiting on the application. In that state, a `system.message` has to follow a tool result event within the same request. The job had sent it alone.

**The retry that also failed.** An engineer resent the event together with a `user.message`. The API rejects that pairing too until the pending tool events are resolved.

**Fix.** The job now holds the update while a tool call is pending. It either places the `system.message` after the tool result event in the same `events` list or sends it once the pending tool events are resolved.

**Exception to remember.** In a session with async tools, the agent calls its tools from scripts that it writes. Such a session can accept a `user.message` with a `system.message` after it during `requires_action`.